`claudeInChromeDefaultEnabled` also applies to sessions in the Claude Code VS Code extension, provided you run Claude Code v2.1.287 or later. Set to `true`, it makes those sessions connect to the browser as they start. Set to `false`, or left unset, a session connects when you type `@browser`. The key is a Boolean saved in `~/.claude.json`.

```json
{
  "claudeInChromeDefaultEnabled": true
}
```